**Comparison: inference hooks and the Cowork EDR integration**

Anthropic's November 5, 2026 announcement for Claude Enterprise described two ways to connect Claude to security tools that an organization already runs: inference hooks and an Endpoint Detection and Response (EDR) integration.

**What each connects to.** Inference hooks link Claude to an organization's data security tools and work with security vendors, so a team keeps the data loss prevention (DLP) and security policies it has already written and applies them to Claude. The EDR integration runs the organization's EDR sensor and works with supported EDR vendors, which the Help Center lists.

**What each looks at.** Hooks cover prompts and tool calls. Prompt hooks send prompts from supported Claude products to the security tool for a check, while pre-tool-call hooks check tool calls in supported products before they run. The EDR sensor watches the isolated virtual machine where Cowork and unified Claude run shell commands and code when they work locally, and it reports to the console that the security team already monitors. Cowork sessions in the cloud fall outside its coverage.

**How each is set up.** Admins manage hooks in Organization settings. The EDR integration is set up through device management on macOS and Windows, and Claude verifies the vendor's signature on the sensor package before installing it each time the virtual machine starts.

**Sensor mode.** EDR sensors run in detection mode, which means they report activity to the security team and don't block it.

**Status.** Both kinds of hook were generally available at the announcement, and EDR in Cowork was in beta.